# How to Work Through an Inbox with Claude for Outlook

Claude for Outlook is Anthropic's add-in for Microsoft Outlook, announced as a public beta. These steps follow the behavior that Anthropic described for it.

1. **Ask for triage.** Tell Claude to triage your inbox. It sorts messages three ways: what needs your response, what it can draft for you, and what is noise.
2. **Look over the drafted replies.** A reply lands as a draft in Outlook's compose pane, with the recipients, subject and body already filled in.
3. **Handle meetings.** Calendar invites check attendee availability and open in Outlook's native event form.
4. **Open attachments where they belong.** If a message comes with a file, open it in Word or Excel. Claude already knows what the sender asked for.
5. **Review, then send.** You review every reply and calendar invite before it goes out. Nothing leaves until you click send.

One customer quoted in Anthropic's Claude for Microsoft 365 announcement described a way of matching a particular person's voice in email: "We can instruct Claude to build a style guide from an executive's prior written communications so our EAs can draft their emails in their voice." EAs are executive assistants. The same customer called this "high-leverage work the team would never have time to set up by hand." The remark is that customer's account of their own use.